A board member at a pension fund worries that adopting AI means handing decisions to machines. She asks how technology leaders at investment firms that already use it talk about the role of people.

One answer comes from Vlad Torgovnik, Chief Information Officer at Millennium, quoted in Anthropic's August 6, 2026 article on the digital risk analyst that the two companies were co-developing with Claude. "At Millennium, we believe AI can help set a new bar for what our people can achieve," he said. He called the work with Anthropic a great example of this, and said it shows how AI is driving innovation in core parts of Millennium's business "while keeping human judgment at the center of decision making." The analyst's design matches that statement: it works under the supervision of risk managers and requires human experts to evaluate and approve its decisions.